Seventeen desktop actions are switched on as soon as a Claude API request declares the computer toolset, `computer_toolset_20260801`; none of them, not even `zoom`, has to be opted into. An application that wants to offer Claude fewer actions works by subtraction, setting `"enabled": false` for a member inside the toolset entry's optional `configs` map.

```python
tools=[{
    "type": "computer_toolset_20260801",
    "configs": {"zoom": {"enabled": False}},
}]
```